An IT administrator, Oluwaseun, looks after a company's seat-based Enterprise subscription. After the fleet updated to Claude Code 2.1.251, developers asked him why their default model had changed when nobody had touched a setting.

The release itself explains it. Claude Code 2.1.251 changed the default model for seat-based Enterprise subscriptions to Opus 5. The change brought those subscriptions in line with other premium plans.

Oluwaseun can tell the developers that Opus 5 is the expected default in that version and that it came with the update. The statement belongs to 2.1.251, and defaults have moved since. The changelog entry for version 2.1.354 says that on Enterprise plans the default stays on Opus 5.5 for now. He should check which version a developer runs before saying which default applies.